A new analyst at a bank spends most of an afternoon typing a company's name and its owners' names into a search engine, opening tab after tab. A colleague researching a similar company goes about it differently, and he asks himself whether this is normal.

Parcha, a company that builds AI compliance tools for banks and fintechs, observed that it is. According to Anthropic's case study, Parcha recognized that compliance analysts at every institution spend hours conducting open-source research, meaning research from publicly available material, on businesses and individuals using Google. Three faults are named: the work is time-consuming, it is unauditable, and it is difficult to standardize.

Parcha saw this need as reaching beyond its enterprise clients. It responded by building a fully agentic open-source intelligence research product with the Claude Agent SDK, aimed at analysts directly.